**Seeing which work items an environment holds**

To find out what work items exist in one environment on the Claude API, place that environment's ID in the URL path and send a GET request. The ID fills the string path parameter `environment_id`, and the path ends in `/work`, which gives `GET /v1/environments/{environment_id}/work`. This beta operation is named List Work Items. Each call covers the one environment named in the path.